# Design note: a download layer over the Anthropic Rust SDK's beta clients

An internal tool needs to fetch three kinds of content: files, skill versions and eligibility lists. In the Anthropic Rust SDK each has a beta `download` method that calls a path ending in `/content` and returns `ByteStream`, so one consumer of `ByteStream` can serve all three.

| Client | Call | Endpoint |
| --- | --- | --- |
| `client.beta().files()` | `download(FileDownloadParams)` | `GET /v1/files/{file_id}/content` |
| `client.beta().skills().versions()` | `download(VersionDownloadParams)` | `GET /v1/skills/{skill_id}/versions/{version}/content` |
| `client.beta().user_profiles().eligibility_lists()` | `download(EligibilityListDownloadParams)` | `GET /v1/user_profiles/eligibility_lists/{eligibility_list_id}/content` |

**Client choice.** The skill version path must go through `client.beta()`, because the non-beta `client.skills().versions()` has no `download`.

**Identifiers.** A file needs `file_id`, and a skill version needs both `skill_id` and `version`. An eligibility list needs only `eligibility_list_id`; its paths have no `user_profile_id`, although the client is nested under `user_profiles()`.

**Metadata.** The descriptive calls return separate types. Files use `retrieve_metadata(FileRetrieveMetadataParams)` (`GET /v1/files/{file_id}`) for `BetaFileMetadata` and `list(FileListParams)` (`GET /v1/files`) for `Page<BetaFileMetadata>`. Skill versions use `retrieve(VersionRetrieveParams)` (`GET /v1/skills/{skill_id}/versions/{version}`) for `BetaSkillVersion`. Eligibility lists use `retrieve(EligibilityListRetrieveParams)` for `BetaEligibilityList`.

**Writes kept outside this layer.** File `upload(FileUploadParams)` (`POST /v1/files`) returns `BetaFileMetadata`, and file `delete(FileDeleteParams)` (`DELETE /v1/files/{file_id}`) returns `BetaDeletedFile`. Version `create(VersionCreateParams)` (`POST /v1/skills/{skill_id}/versions`) returns `BetaSkillVersion`, and version `delete(VersionDeleteParams)` (`DELETE /v1/skills/{skill_id}/versions/{version}`) returns `BetaDeletedSkillVersion`.